Startup code for a harbor's berth-scheduling service, written in Go, opens each dependency in turn and exits if one fails. The developer wants the Claude connection, made through the port authority's Google Cloud project, to follow the same pattern and needs to know what the constructor takes and gives back.

For Claude Models on Google Cloud (Anthropic managed), the constructor is `googlecloud.NewClient`. It accepts two arguments, a context and a `googlecloud.ClientConfig`, and returns two values, a `*googlecloud.Client` and an error.

```go
import "github.com/anthropics/anthropic-sdk-go/v2/googlecloud"

client, err := googlecloud.NewClient(ctx, googlecloud.ClientConfig{})
if err != nil {
    return err
}
```

With an empty config, settings come from environment variables such as `ANTHROPIC_GOOGLE_CLOUD_WORKSPACE_ID`. Values given as `Project` and `WorkspaceID` win over the environment. A project on the bare module path drops `/v2` from the import and needs v1.83.0 or later. The client is in beta.